A reader looking for the summary, cost and duration of a run finds them at the very end of the report, under the heading `✅ Final Result`:

```markdown
## ✅ Final Result

Successfully removed debug print statement from file and added review comment to document the change.

**Cost:** $0.0347 | **Duration:** 18.8s
```

These figures are sample data. Above that ending come the turns, divided by `---` rules, and above those sit the loaded-tool count under `🚀 System Initialization` and the report's title. This layout is the "Claude Code Report" format in `sample-turns-expected-output.md`, a test fixture of the anthropics/claude-code-action repository.